Inside `take_finished`, the result-collecting helper of Anthropic's Python async tool loop example for the Claude Messages API, a done future goes through three steps. Its entry is deleted from the `running` dict, its package name is popped from the `packages` dict, and `future.exception()` is checked. `None` leads to a normal final result, while an error leads to a failed one.

```python
del running[tool_use_id]
package = packages.pop(tool_use_id)
error = future.exception()
if error is None:
    results.append(
        {
            "type": "tool_result",
            "tool_use_id": tool_use_id,
            "content": future.result(),
        }
    )
else:
    results.append(
        {
            "type": "tool_result",
            "tool_use_id": tool_use_id,
            "content": f"{package}: {type(error).__name__}: {error}",
            "status": "failed",
        }
    )
```